**Q: New to this. I told Claude to put one JSON dictionary inside `<athlete_sports>` tags. How do I turn that into a real Python dict?**

Extract the tag's contents, take the first match, and parse it. That is the approach in the Claude Cookbook recipe "Prompting Claude for JSON mode" (March 3, 2024), where `message` holds Claude's reply text:

```python
import json
import re

def extract_between_tags(tag: str, string: str, strip: bool = False) -> list[str]:
    ext_list = re.findall(f"<{tag}>(.+?)</{tag}>", string, re.DOTALL)
    if strip:
        ext_list = [e.strip() for e in ext_list]
    return ext_list

athlete_sports_dict = json.loads(extract_between_tags("athlete_sports", message)[0])
```

The `[0]` is needed because the helper returns a list of strings even when the tag appears once. In the recipe's run on `claude-haiku-4-5`, the result was a dictionary with entries such as `'Serena Williams': 'Tennis'`.